Lena, an IT lead at a fintech company, has prepared a Claude Code policy for hundreds of Macs and Windows PCs. She worries about pushing it everywhere and only later learning that the machines never picked it up.

The README for Claude Code's MDM examples in the anthropics/claude-code repository advises testing on a single machine before deploying managed settings to a fleet. On that machine, Lena runs this command inside Claude Code:

```
/status
```

She then checks that the list under **Setting sources** includes the managed source. Examples of what to look for are `Enterprise managed settings (plist)` on macOS and `Enterprise managed settings (HKLM)` on Windows. The check matters because the templates are community-maintained and may be unsupported or incorrect, and she is responsible for her deployment. With the source confirmed, she proceeds to the rest of the fleet.